**Q: What fields come back in a Claude citation for a PDF?**

There are five. With citations enabled on a PDF document block, through `"citations": { "enabled": True }`, every citation Claude returns contains:

- `cited_text`: the exact text from your document that Claude is referencing
- `document_index`: which document it came from, if you supplied several
- `document_title`: the title you assigned to that document
- `start_page_number`: where the cited text begins
- `end_page_number`: where the cited text ends

Together these tell you what was quoted, from which document, and on which pages. Page locations apply to PDFs. Plain text documents return `CitationCharLocation` objects instead, which give character positions within the text.